**Q: I'm setting @claude up to talk to our Snowflake account. Is there an API reference in Anthropic's plugins repo, and what host do calls go to?**

Yes. Anthropic's claude-tag-plugins repository on GitHub holds plugins that connect @claude to SaaS services, one plugin per service. Its Snowflake plugin contains a skill called snowflake-api, and that skill's `references/api.md` file is an endpoint reference for the Snowflake SQL API v2. The base URL it gives is built from your account identifier:

```
https://${SNOWFLAKE_ACCOUNT}.snowflakecomputing.com
```

Paths such as `/api/v2/statements` are appended to that base. The file also points to Snowflake's official documentation at `https://docs.snowflake.com/en/developer-guide/sql-api/`.